To exercise the support agent in Anthropic's agent-sdk-workshop customer-support breakout on its full queue, send "Work through all open tickets in priority order." For the angry billing complaint, use "Triage T-1050. The customer sounds angry — be careful." The Enterprise single sign-on problem is probed with "Is T-1048 something I can fix or does it need engineering?" A short reply to the self-serve question comes from "Draft a reply to T-1049 that's friendly but takes under 10 seconds to read." Together these four messages are the breakout's suggested test prompts.